**Decision guide: does the Enterprise offering of Claude for Teachers fit a school or district?**

An administrator who is considering Anthropic's Claude for Teachers can work through five questions, each answered from Anthropic's announcement of the offering.

**1. Is the organization of the right kind?** Anthropic made the offering available to US K-12 schools and districts, those serving kindergarten through twelfth grade. Individual schools and whole districts are both named.

**2. What does it cost?** Anthropic describes it as a free Enterprise offering and attaches a condition: "It's free for qualifying organizations."

**3. How many teachers can it reach?** A school or district can use it to bring Claude for Teachers to every teacher.

**4. What do teachers receive?** They get the same teaching skills, along with the connection to academic standards in all 50 states.

**5. What does the administrator have to work with?** By Anthropic's account, administrators get the controls they need for a rollout. Three of the included features concern accounts and access. Single sign-on generally means logging in with one organizational identity, role-based access control means permissions set by role, and domain capture means gathering accounts on an organization's email domain under that organization. The fourth item is a contract, a K-12 data processing agreement, which is the kind of document that sets out how a provider handles an organization's data.

For example, a US K-12 district that qualifies could offer Claude for Teachers to all of its teachers at no charge, with those four features included.